An admin who grants Claude access in Slack can aim it at one public or private channel, at all the channels of one workspace, or at every connected workspace and channel together. Claude Tag calls these three levels scopes, and a bundle of access applies at one of them. The matching settings are a channel's page, a workspace's page, and the **Slack** page. All three are reached from `claude.ai/admin-settings/claude-tag`, under **Claude's access**, on the **Channels** tab.